Every vault failure so far had been a 403, so the developer of a conference agenda assistant wrote error handling for that status only. Then a script that tests a saved calendar login crashed on a 400. The script runs in a `limited` cloud sandbox on Claude Managed Agents (beta, header `managed-agents-2026-04-01`), and the login is a vault credential of type `mcp_oauth`.

Validating an `mcp_oauth` vault credential from a `limited` sandbox returns 400, with a message beginning `Requests sent from a sandbox with restricted network access are not allowed to validate a credential.` The errors for vault creation, updates, `auth` contents, and keys owned by another organization use 403. The validation call should be moved out of the sandbox. More entries in `allowed_hosts` will not clear it, and `unrestricted` networking lets anything in the sandbox leave it.